**Q: Refused batch request under Linked billing: whose invoice does it land on?**

Neither invoice. With Linked billing (in beta, part of Claude Platform OAuth), your app marks the Claude API requests that a linked customer's Claude organization pays for. Message Batches can't bill a customer, so a batch request marked that way is refused. Its result is `errored` with an `invalid_request_error`, and nobody is billed for it: the customer isn't charged, and your organization isn't either.

This applies only to the refused request. The other requests in the same batch run as usual, and those sent with `bill_to` set to `self` or without `billing_policy` are billed to your organization.